**A refusal, step by step, in the thread helper**

`stop_reason: "refusal"` sets off this sequence in the SDK thread helper for Claude message threads (beta):

1. The refusal response is returned to the caller as usual.
2. The helper doesn't keep the turn and takes back the messages given to that call.
3. The next turn is a new create request built on the conversation from before the refused turn.

The application's part is to supply a rephrased message. The same sequence runs if code stops reading a stream after the stream has shown `stop_reason: "refusal"`.